A graduate researcher, Arjun, is tidying a Claude Code plugin before sharing it with his lab. His helper scripts and notes have inconsistent names, and he is tempted to give the configuration files friendlier names while he is at it.

The plugin-structure skill in Anthropic's plugin-dev plugin sets separate conventions for three kinds of supporting file. Scripts get descriptive kebab-case names (lowercase with hyphens) and an appropriate extension, as in `validate-input.sh`, `generate-report.py` and `process-data.js`. Documentation goes in kebab-case markdown files such as `api-reference.md`, `migration-guide.md` and `best-practices.md`. Configuration files use the standard names `hooks.json`, `.mcp.json` and `plugin.json`.

Arjun renames his scripts and notes to say what each one does. He leaves the three configuration files under their standard names, which are the names that appear in Claude Code's component discovery steps.